# Tracing a 1M-token context or getting past a strict proxy

Recording a full 1M-token context window in a Claude API OpenTelemetry span takes about 4 MB, well above the 0.75 MB default. The opposite problem arises when an observability platform or its proxy turns away large requests. One setting handles both: the per-span content limit of Full content mode, the mode that exports prompts and responses. Decrease it to address rejections. Increase it or take it off to preserve long text, provided the platform accepts bigger payloads.